**`version` versus `checksum` in the Claude Desktop configuration**

`version` is an integer in the Admin API's `desktop_config` response for a Claude Desktop deployment, and it increases with every change to the configuration. It is the field to compare when detecting changes. The neighboring `checksum` field is a digest of `config` and `group_settings` as returned and does not include `status`, so it can't be relied on to reveal every change.